**How do security teams at investment firms work with Claude?**

Anthropic's guide "The AI investment firm" describes two ways. Security teams work with Claude in red-team, blue-team, and purple-team exercises. Separately, agents enrich and triage alerts for the security operations team. The guide places both activities in its back-office chapter on engineering, data, and security, within the use case of working with Claude across the software lifecycle. In that same use case, Claude also checks engineers' code changes for security issues.